Noor maintains a Go reporting service for a nonprofit. While mapping the spending details that come back with a staff member's ask for a higher cap, she declared two fields as plain strings, and decoding the sample payload fails on both.

The fields are `scope` and `source` in the `spend_summary` returned by Get Spend Limit Increase Request, a beta organization endpoint of the Claude API. In the example response each one is an object, not a string:

```json
"scope": {
  "type": "user",
  "user_id": "user_01WxYzAbCdEfGhJkMnPqRsTu"
},
"source": {
  "type": "user",
  "user_id": "user_01WxYzAbCdEfGhJkMnPqRsTu"
}
```

Both carry `type` `"user"` and a `user_id`. Noor replaces the two strings with a small struct holding those keys. The value `"user"` differs from the `"user_actor"` type on the example's `actor` object.